Check which Zod version a TypeScript project has before defining tools for Claude with the Anthropic SDK's beta tool runner, the helper that runs tools automatically. At 3.25.0 or higher, the recommended route is open: type-safe definitions with Zod validation, written with `betaZodTool()`. A project that avoids Zod can describe inputs in JSON Schema instead, accepting that Claude's input reaches `run` with no runtime validation and adding checks there if needed. The helper for that route is `betaTool()`.